**Decision guide: does Apollo Skills fit a GraphQL project?**

A developer who uses Claude Code on a GraphQL codebase can check the Apollo Skills plugin against the project with three questions. The answers rest on what the plugin's entry in the Claude plugin marketplace says about itself.

**Is the work done with an AI coding agent on Apollo tooling?** Apollo Skills supplies agent skills to AI coding agents that work with Apollo GraphQL tools and technologies. Its marketplace entry presents them as Apollo GraphQL agent skills for Claude Code, so a Claude Code user on an Apollo project is the case that the listing describes.

**Does the project use a technology that the plugin names?** The coverage includes Apollo Client and Apollo Server, along with Apollo Federation, Apollo Connectors and Apollo Router. It also takes in the Rover CLI, Apollo iOS, Apollo Kotlin and the Apollo MCP server. A project that combines Apollo Server with Apollo Kotlin, for example, has both parts on the list, and so does one that pairs Apollo Federation with Apollo Router.

**Is the task one of the listed topics?** By the listing's own account, the plugin addresses three areas: the design of GraphQL schemas, the optimization of queries, and best practices for GraphQL. Designing a schema falls under the first area, and optimizing a query falls under the second.

When all three answers are yes, the project sits inside the scope that the Apollo Skills listing claims. For a tool or topic that the listing does not name, the plugin's source can be opened from the "View source" link on its marketplace page.